# How to prepare OAuth 2.0 on a remote MCP server for Claude

This procedure is for developers whose remote MCP (Model Context Protocol) server lets each Claude user sign in with their own account through OAuth 2.0. Settle authentication before you write any tool code. Claude's OAuth client departs from the generic MCP specification in a few places, so compare your setup with Claude's client itself.

1. **Confirm the specification version.** Claude follows three versions of the MCP authorization specification: 2025-03-26, 2025-06-18, and 2025-11-25. Check your authorization setup against them.

2. **Give Claude a client identity.** With Dynamic Client Registration (DCR), Claude registers itself as a client with your authorization server. An authorization server without DCR can still work, because there are other ways to provide Claude with an OAuth client identity.

3. **Allow the redirect URIs.** There are two cases. For the hosted Claude surfaces, allow this exact URI:

   ```
   https://claude.ai/api/mcp/auth_callback
   ```

   For Claude Code, allow a loopback redirect, meaning one that returns to the user's own machine.

4. **Support token refresh.** When an access token expires, Claude refreshes it. Claude has requirements for the token endpoint that handles the refresh, so verify that your endpoint meets them.

Move on to tool code once all four checks are done.